**Q: So I've joined my Zoom Video SDK session in the browser, audio and video are fine, and I've got a handler on `command-channel-status`, but it's been totally silent. What am I missing?**

Check whether you call `client.getCommandClient()` after the join. That call activates the command channel, the Zoom Video SDK feature for custom messages between participants. Without it, the channel may never connect, and the `command-channel-status` event will never fire. The Zoom plugin's Web example in Anthropic's knowledge-work-plugins repository names this missing call as the cause of that symptom. Call it explicitly, then register the listener:

```javascript
await client.join(topic, jwt, userName);
const cmdClient = client.getCommandClient();
client.on('command-channel-status', (status) => { /* ... */ });
```